A cron job at a recruiting startup exists only to renew OAuth tokens before they expire, so that an agent can keep reaching a calendar service through its MCP server. When the job misfires, interview scheduling fails, and the developer is tired of maintaining it.

Claude Managed Agents (beta) handles this through vaults. A vault contains stored OAuth credentials. When an agent uses MCP tools that require authentication, the developer passes `vault_ids` while creating the session to reference that vault, and Anthropic manages token refresh on the developer's behalf.

```python
scheduling_session = client.beta.sessions.create(
    agent=agent.id,
    environment_id=environment.id,
    vault_ids=[vault.id],
)
```

That example is Python. The same field is `vaultIds` in Java, `vaultIDs` in PHP, `VaultIds` in C# and `VaultIDs` in Go. The vault must be created and the credentials registered in it, after which session creation only refers to it by ID.